**Skill hook limits in Claude Code**

Skill hooks, the hooks that skills register in Claude Code, became subject to a limit in version 2.1.304. The limit applies to the skills of one origin taken together, where an origin is a repo, the user's own folder, or a plugin. Those skills can register at most 1,024 hooks and 16,384 matcher characters per session.